**A colleague asked me who came up with the framework behind our AI fluency training. Did Anthropic invent it?**

Two professors developed it. Claude Academy's AI Fluency for pK-12 Train the Trainer course is based on the AI Fluency Framework, which is the work of Prof. Rick Dakan of Ringling College of Art and Design and Prof. Joseph Feller of University College Cork. Anthropic and the American Federation of Teachers hold the 2026 copyright on the course materials, but credit for the underlying framework goes to Dakan and Feller, so those are the names to give your colleague.